PlaceCall is a Claude marketplace plugin that makes phone calls to US businesses with an AI caller, and it begins every call with two disclosures. The opening tells the business that the caller is an AI assistant, and it says that the line is recorded. Its listing describes this opening as applying to each call.